# Practice problems: workspaces and federated tokens on the Claude API

**Setup.** An organization uses Workload Identity Federation, in which workloads exchange a JWT from their identity provider for a short-lived Anthropic token that acts as a service account. It has its default workspace plus two more, Search and Support. A newly created service account is the target of a federation rule enabled for both Search and Support.

**1. Which workspaces can the new service account act in right away?**
Only the default workspace, because every service account is a member of it. Search and Support each require adding the account as a member. The same holds if it uses a service account key scoped to the organization.

**2. The account is added to Search. An exchange request omits `workspace_id`. What happens?**
The exchange fails. A federated token is scoped to exactly one workspace, and a rule enabled for more than one workspace (or for all) requires the request to set `workspace_id` to one of them.

**3. The request sets `workspace_id` to Support. What happens?**
It fails too, since the service account is not a member of Support.

**4. The request sets `workspace_id` to Search and succeeds. Which rate limits apply?**
Those of Search. A federated token follows its workspace's rate limits and usage attribution just as an API key does.

**5. Suppose the rule were enabled for Search alone. Where is the token scoped?**
It is scoped to Search.

**6. The Search and Support teams share a production EKS cluster and also run GitHub Actions. How many federation issuers are typical?**
Two, since issuers (registered identity providers) usually follow environments. The teams can be separated by rules, because one issuer can have many, split by team, namespace or permission level.